**Q: I left an SSH session in Auto mode, closed Claude Desktop overnight, and the next morning it opened in Plan mode. I figured the app always restores the mode it saved. Doesn't it?**

Not in every case. Claude Desktop v6.28899.2 (2026-11-19) changed how SSH sessions in Code pick their permission mode at launch. A session saved in Auto, Accept edits or Bypass permissions stayed in Plan or Manual if it had moved to one of those two modes while the app was closed. So if your session switched to Plan overnight, the app kept it in Plan at launch instead of putting it back into the Auto mode that it had saved.